**IFS Nexus Black and the Conditions of Industrial AI**

IFS Nexus Black builds AI-powered software for companies in manufacturing, field service, energy, aerospace and defense. It pairs AI specialists with the industrial knowledge of IFS, a global software company with four decades of experience. That experience spans manufacturing, energy, utilities, telecoms, construction and engineering, aerospace and defense.

The company's flagship product is Resolve, an AI assistant built on Claude, Anthropic's AI model. Resolve works alongside engineers on transmission poles, in engine rooms and out in the field, and it is the first major product to come from IFS Nexus Black's work with Anthropic.

Anthropic's customer story on IFS Nexus Black argues that industrial AI has to function in the actual places where the work happens, and it gives three examples. An engineer who is wearing gloves cannot type into a chatbot. An offshore wind farm needs systems that keep working without signal. A manufacturing plant needs a solution that works with machinery that is 40 years old. Errors in these settings are expensive: a single mistake can prolong a power outage, shut down a production line or cost millions in wasted inventory.

Those stakes explain the emphasis that the company puts on safety. Kriti Sharma, CEO of IFS Nexus Black, said the company works "in environments where safety and compliance aren't optional," and added: "If you don't build AI safety-first in our world, lives are put at risk." The customer story says that Anthropic's commitment to safe and reliable AI aligns with the operational requirements of industries where system failures have severe consequences.